# Code review: a Python eval runner for a Claude app

The runner follows the `/claude-api build-eval` layout, with scored cases in `results.jsonl` and failed attempts in `errors.jsonl`. All names in the excerpt are the author's own helpers.

```python
try:
    out = run_app(case)
    row = {"grade": grade(out), "status": "ok",
           "model": CONFIG_MODEL, "cost_usd": price(out)}
except Exception:
    row = {"grade": 0, "status": "ok"}
append_result(case, rep, row)
```

**The `except` branch.** A tool exception or grader crash lands in `results.jsonl` as a zero, which counts broken plumbing as a model failure. The row also occupies the `(case, rep)` key, so resuming after a crash skips this case permanently. Send such attempts to `errors.jsonl`.

**The fixed `status`.** A response that hit `max_tokens` needs `status` set to `truncated`. The report then counts the row and excludes it from the means. With `ok` hard-coded, a clipped answer is averaged in as though it were wrong.

**`CONFIG_MODEL`.** This records what was requested. Take `model` from the response instead, and fail the attempt loudly if it differs from the request by more than documented alias-to-snapshot resolution. A provider fallback or capacity reroute invalidates the comparison. Because fallback may leave no trace in response fields, also compare aggregates with the provider's usage or billing records where those are exposed.

**`cost_usd`.** Remove this calculation, since a rate inside the runner can go stale after a model swap. Cost is derived later from each row's `model` and `usage`. If `grade` calls a judge model, record `judge_model` and `judge_usage` too; otherwise up to half of the true spend goes unseen.